The client-side fallback middleware is the component in the Claude SDKs that implements client-side fallback, one way of letting another model take over a refused Claude API request. Each SDK has its own names and options for the middleware, and the middleware differs by programming language. For that reason the Client-side fallback reference on Claude Platform gives the names and options SDK by SDK and describes the differences between languages.